`POST /v1/agents` is the Create Agent endpoint for Managed Agents in the Claude API. It is in beta, so every request must send `managed-agents-2026-04-01` in the `anthropic-beta` header. The response is a `BetaManagedAgentsAgent` object with `type: "agent"`. Its fields include `id`, `name`, `description`, `system`, `model`, `tools`, `skills`, `mcp_servers`, `multiagent`, `metadata`, `execution_identity`, `created_at` and `archived_at`.

```
POST /v1/agents
anthropic-beta: managed-agents-2026-04-01
```